An accessibility-audit service lets Claude wander through client websites, and its operator wants a hard ceiling on how many requests one audit can make.

When you drive the browser toolset yourself (it is in beta in Anthropic's Python and TypeScript SDKs), the ceiling is an ordinary counter in your loop. Anthropic's example without the tool runner defines `MAX_TURNS = 10` and makes one request per pass, each using `claude-opus-5-6` with `max_tokens` set to 1024.

```python
MAX_TURNS = 10

for _ in range(MAX_TURNS):
    response = client.beta.messages.create(
        model="claude-opus-5-6",
        max_tokens=1024,
        tools=[browser],
        messages=messages,
    )
```

TypeScript counts the same way:

```typescript
const MAX_TURNS = 10;
for (let turn = 0; turn < MAX_TURNS; turn++) {
  // request, run the calls, append the results
}
```

`browser` is the driver that operates the browser. The loop also breaks before the tenth pass if a response contains no calls for that driver.